Trust in institutions, government, and politics is a big problem in the country, in the view of the National Domestic Workers Alliance's president, who counts worker organizations among the last institutions working people do trust. She ranks that trust above anything else and so accepts going without conversation data from the alliance's AI support tool, Ask Aya. This argument was made to Anthropic by Ai-jen Poo.